`TranscriptionManager::SetMessageHandler` registers a callback that receives each `TranscriptionMessage` in the Zoom plugin's live transcription example for the Zoom Video SDK on Windows. The example, from the anthropics/knowledge-work-plugins repository, passes it a lambda meant for processing captions, such as saving them to a file or analyzing them. That lambda calls `SaveTranscript` with the speaker's name and the text only when `msg.isFinal` is true.

```cpp
m_transcription->SetMessageHandler([](const TranscriptionMessage& msg) {
    // Process transcription (e.g., save to file, analyze)
    if (msg.isFinal) {
        SaveTranscript(msg.speakerName, msg.text);
    }
});
```